**In the pdf skill's fields.json, `pdf_width` and `image_width` look like two names for the same thing. Can I use whichever I like?**

No, the key names signal which coordinate system the bounding boxes use. FORMS.md in the pdf skill (anthropics/skills repository) pairs each set of keys with a method for filling non-fillable forms. `pdf_width` and `pdf_height` mean PDF coordinates and belong to Approach A, where coordinates are taken directly from form_structure.json, the structure extraction output:

```json
{"page_number": 1, "pdf_width": 612, "pdf_height": 792}
```

`image_width` and `image_height` mean image pixel coordinates and belong to Approach B, which uses refined pixel coordinates from zoomed crops of the page images:

```json
{"page_number": 1, "image_width": 1700, "image_height": 2200}
```

The fill script, `fill_pdf_form_with_annotations.py`, auto-detects the coordinate system and handles conversion.